Nothing is broken, yet school administrators keep writing to Kwame's team because they cannot copy a timetable from one term to the next. Kwame works in senior support and has no fix to request, since the software behaves as designed. He needs to know who should hear about it.

For this, the customer-escalation skill in Anthropic's customer-support plugin gives the L2 → Product path, from senior support (L2) to product management. It applies when a feature gap causes customer pain, a design decision is needed, a workflow doesn't match customer expectations, or competing customer needs require prioritization.

The escalation should include the customer use case, the business impact, the frequency of the request and, if known, competitive pressure. Kwame describes how administrators plan each term, what the gap costs, and how often the request arrives. He mentions rival products only if he knows something about them.